**Q: MCP Apps: could a server register its UI ahead of time and return a link to it in the tool result?**

The authors of SEP-1865 (the Model Context Protocol proposal for MCP Apps, created 2025-11-21) weighed that option under the name "resource links." With it, UI resources would still be predeclared, but a tool's result would carry links pointing to them. The SEP deferred the idea, and the reason it gave was gaps in performance optimization. In the accepted design, tools reference predeclared `ui://` resources through metadata, so a host can prefetch the template before the tool executes. SEP-1865 has Final status and records the design as accepted; the current specification has the authoritative requirements.